Each `limits` entry in a call to Set Workspace Rate Limits (Claude Platform's Rate Limits API) either sets an absolute value or clears the override with `null`. Because nothing is added to or subtracted from the current number, sending the identical request a second time is safe. One caution applies: the resend overwrites whatever someone else changed in the meantime on the limiter types it names. Resending the Python argument below sets requests per minute back to 2,000 even if a colleague had since lowered it. Setting workspace limits isn't supported on Claude Platform on AWS.

```python
limits=[{"type": "requests_per_minute", "value": 2000}]
```